A platform engineer runs an internal service that relays her department's AI model calls. As the agency rolls out Claude's desktop app, she opens a ticket asking where to enter her service's address and how to get a key for it.

Neither piece is available. Claude for Government doesn't support routing Claude Desktop through an LLM gateway (a relay for model requests) that the agency runs, and it doesn't issue API keys for model requests. Model requests are proxied through the Claude for Government service to the model endpoint inside the FedRAMP High boundary. For visibility into Claude Desktop activity, she has two other tools: the agency's network proxy, which sees the traffic routed through it, and the OpenTelemetry export, which sends tool-call metadata to the agency's collector once an administrator sets **Telemetry endpoint** on the Config page.